**Environment variable credentials in Managed Agents vaults**

An environment variable credential is a secret stored in a Claude Managed Agents (beta) vault. Code in the sandbox sees a placeholder instead of the real value. Managed Agents swaps in the real secret only in outgoing HTTPS requests to the hosts that the credential allows. This keeps the secret out of the model's direct reach, with one exception: a service can send it back, as an endpoint that echoes request headers does. Environment variable credentials are not available with self-hosted sandboxes.